**Q: What should I decide before handing work to AI?**

Three things: the right task, the right tool, and the right data to bring. You also decide what should stay with you. Claude Academy's AI Fluency for Small Businesses course calls this Delegation. It is the first half of the Delegation-Diligence loop in the course's 4D Framework, and the second half, Diligence, is taking responsibility for what comes back.

With a customer feedback summary, Delegation means settling what you want AI to do with it, which AI tool suits that job, and which parts of the document are appropriate to share and which stay protected.